A policy analyst at a city transit agency uses the cheaper model for everyday memos and switches to the expensive one only for the annual ridership study. He assumes this habit saves money and wonders whether it still makes sense.

Anthropic's article of November 12, 2026 suggested reconsidering it. It recommended Claude Opus 5.5 as the "daily driver" for knowledge work, a phrase it defined as the model you leave selected for research, analysis, and writing or producing memos, reports, spreadsheets, and decks. For people who use Sonnet daily and save Opus for heavy analysis or complex projects, Anthropic's reasoning was that a more capable model can finish a task by doing less work, and that this can offset much of its higher price per token. On that advice, the analyst would keep Opus 5.5 selected for routine memos as well as the big study.